**If we lock design system management down to a few people in standalone Claude Design, does everyone else lose design systems completely?**

They keep most of what they use. On Enterprise plans, the Claude Design Admin permission reserves only three actions in the standalone Claude Design app: publishing a design system across the organization, setting the organization default, and deleting a design system. Users without the permission can still create, edit, and use any published design system. When one of them tries to publish, set the default, or delete, they see a note directing them to contact their administrator. The permission has no effect on design systems created in Artifacts.